**Q: New to this. Are there rules my plugin has to follow to be in Anthropic's directory, or is it just a matter of the files being set up properly?**

Correct files aren't the only requirement. Every plugin in Anthropic's directory must comply with two documents: the Anthropic Software Directory Terms and the Anthropic Software Directory Policy. Read both before you submit through the developer portal at claude.ai/directory/manage:

- Terms: https://support.claude.com/en/articles/13145338-anthropic-software-directory-terms
- Policy: https://support.claude.com/en/articles/13145358-anthropic-software-directory-policy

They apply in addition to the directory's checks on `plugin.json`, the README, the license, and the rest of the plugin folder.